**Q: Where does Claude actually get what it knows? I'm also trying to work out why my token use runs higher than I planned.**

Claude's knowledge of the world has two origins: it was either baked into the model during training, or it is part of the current context. Claude Academy's "How context affects Claude's performance and cost" addresses both of your questions. It covers where Claude's answers come from, where you might be spending more tokens (the unit in which Claude usage is measured) than you expected, and how to be intentional about trading cost against quality. You'll find it in the AI Fluency collection.